Two event types on a Claude Managed Agents (beta) stream lack the dotted `{domain}.{action}` form seen in persisted types such as `agent.message`. They are previews, sent only to connections that opt in and never stored. The first tells the client the `type` and `id` (C#, Go: `Type`, `ID`) of an event that has started generating; it is called `event_start`. The second brings content piece by piece and points to the previewed event through `event_id` (Java: `eventId`; PHP: `eventID`; C#, Go: `EventID`); its name is `event_delta`.